**If Claude is categorizing everything in QuickBooks for me, can I just approve whatever it suggests and skip the accountant at tax time?**

No. Claude can make mistakes when you use the Intuit QuickBooks plugin, so check each change before you approve it. When Claude proposes something, such as categories for last month's transactions, review the proposal first and then make your selection; "Decline" (or "Deny" in Cowork) is among the options.

For financial or tax decisions, talk to a qualified accountant. Intuit QuickBooks in Claude helps with categorizing transactions, reconciling accounts, and managing bills, but its proposed changes still need your review.